**If I forget the token for a private repo, will `sessions.create` reject the request up front? I'd like to catch that in my error handling. (Claude Managed Agents, Python.)**

No, the problem surfaces later than that. `authorization_token` is an optional field on a `github_repository` resource, so Claude Managed Agents (beta) creates the session without it. The failure arrives afterward, when the private repository cannot be cloned. A successful `client.beta.sessions.create` call therefore doesn't prove that the code was mounted.

Check for the token in your own code before making the call, and include it for every private repo:

```python
{
    "type": "github_repository",
    "url": "https://github.com/org/repo",
    "authorization_token": "ghp_your_github_token",
}
```

Cloning a private repository calls for the `repo` scope on that token.